**Can I see Claude usage per person next to what's running on our endpoints?**

*We use Neo to watch AI agents, MCP servers, and extensions on laptops. I'd like to line that up with who is doing what in Claude, Claude Code, and Cowork. Possible?*

Yes, Neo Security has an integration for that. It uses the Claude Compliance API, the interface through which security platforms monitor Claude activity, to bring Claude Enterprise conversation content and audit log events into the Neo console. Your team gets a user-attributed view of how Claude, Claude Code, and Cowork are used, shown alongside Neo's endpoint view of AI agents, MCP servers, and extensions. The Neo Security setup guide covers the connection once your Primary Owner has enabled the Compliance API.